An engineer drafts five scoring rules for a real-estate listing writer built on the Claude API and sends them to the product lead. The reply is a string of questions: did you think about tone, about length, about mentioning nearby schools?

Those rules are an eval rubric, the list of criteria that a grader applies to each output of the app. A rubric proposal for a Claude app should show its work in two lists: the criteria being included, and the ones considered and left out, with a line on why. An entry might read, "Mentions nearby schools: left out, because most test inputs contain no school data."

With both lists in view, the product lead can pull a dropped criterion back in. She no longer has to wonder whether the engineer thought of it at all.